The Tavily plugin for Claude Code lets users invoke its skills directly. There are five commands:

```
/tavily-search
/tavily-extract
/tavily-crawl
/tavily-map
/tavily-research
```

They match the plugin's capabilities: searching the web, extracting content from URLs, crawling websites, discovering the URLs on a site and running research that produces cited reports. Using a command is an alternative to asking Claude in a plain-language prompt.